# The machinery around an agent on Kubernetes

A Claude Agent SDK agent is a process, and hosting it for many tenants means deciding how processes are assigned, confined and observed. The Kubernetes tier of the Claude Cookbook recipe "Hosting your agent" answers these questions for a Python research agent.

Assignment works per session, where a session is a single conversation. A request enters at a gateway and follows the route gateway → Redis → pod. Because every session has a pod to itself, each conversation has a separate blast radius. New sessions skip cold-start latency thanks to a standby pool of pods that are warmed in advance.

Confinement concerns egress, the traffic leaving a pod. Two components lock it down together: a NetworkPolicy and an allowlisting proxy. With both in place, api.anthropic.com is the only destination that a prompt-injected agent can reach.

Observation comes from the SDK itself, which emits OpenTelemetry spans for every turn and every tool call. Two environment variables in the Kubernetes Deployment direct those spans to a collector, and the container's HTTP server, `server.py`, needs no edits:

```bash
OTEL_EXPORTER_OTLP_ENDPOINT=http://your-collector:4317
OTEL_SERVICE_NAME=research-agent
```

The tier can be studied on one machine without a cloud account, since it runs end-to-end on a local kind cluster:

```bash
cd hosting/kubernetes
ANTHROPIC_API_KEY=sk-ant-... ./kind-quickstart.sh
```

When the script runs, it prints bearer tokens for the demo tenants alice and bob. Clients then send the same `curl -N POST /sessions/{id}/messages` request used with the recipe's Docker and Modal tiers. The differences are the target, which is the gateway on port 8080, and an `Authorization: Bearer <token>` header carrying a tenant's token.